**`get_session_messages()` in the Python Agent SDK**

`get_session_messages()` retrieves the messages of a past session in the Python Agent SDK and returns them as a list of `SessionMessage` objects. It is synchronous and returns immediately. `session_id` is required. `directory` names the project directory to look in, and all projects are searched when it is omitted. `limit` sets the maximum number of messages returned, and `offset` (default `0`) skips that many messages from the start.

```python
def get_session_messages(
    session_id: str,
    directory: str | None = None,
    limit: int | None = None,
    offset: int = 0
) -> list[SessionMessage]
```